**The single `Bash` call that launches an eval**

`Bash` starts each eval run in `/claude-api hillclimb`, the loop that improves a Claude-powered app against a fixed eval. One call executes the eval command directly and sets two options:

```
run_in_background: true
timeout: 7200000
```

The `timeout` is in milliseconds and must cover the whole run; 7200000 ms is the normal upper limit, and a shorter eval can use less. If `timeout` is left out, the background command may be stopped after 30 minutes. A one-shot headless `-p` run is the exception and runs the eval in the foreground.